The add-an-agent steps in a Keycloak realm for self-hosted Claude Managed Agents run at two different times. Agents and subagents that already exist get their Keycloak users during the initial setup. New ones get theirs only after the deployment's operator has set up their server. The order matters because, until the operator finishes that work, the deployment can refuse to save an agent that names the MCP server.